**`@claude approvals rerun`**

`@claude approvals rerun` is a comment that makes Claude Approvals evaluate an open pull request now.

```text
@claude approvals rerun
```

It is useful after a change to the policy file, `.claude/approvals.yml`, has merged into the default branch, because open pull requests receive the new rules only from their next evaluation. Approvals can still read the earlier copy of the policy file for a few minutes after the merge.